`/claude-api preserved-thinking-migration` addresses one specific Messages API problem: edits to conversation history that invalidate `thinking` blocks. It helps in three ways, by finding those edits, measuring them and fixing them. The subcommand belongs to the `claude-api` Agent Skill, the open-source reference skill that ships with Claude Code, and it is typed like this:

```text
/claude-api preserved-thinking-migration
```